# How to set up prompt caching for a growing Claude conversation

Prompt caching on Claude Platform reuses a cached prompt prefix from a recent request, which lowers processing time and cost. The prefix is the opening part of the prompt that repeats from one request to the next. These steps suit a multi-turn chat.

**Step 1: Turn on automatic caching.** Add one top-level `cache_control` field to the request. The cache breakpoint, which marks the end of the cached content, lands on the last cacheable block. As the conversation gains turns, the breakpoint moves forward with it. If you want to choose exactly what is cached, use explicit cache breakpoints, which place `cache_control` on individual content blocks.

**Step 2: Pick a lifetime.** The default is 5 minutes, and every use of the cached content refreshes it at no extra cost. That fits a conversation whose turns arrive close together. For longer gaps there is a 1-hour lifetime, which has a higher cache write price than the default.

**Step 3: Change effort in the way that keeps the cache.** Effort is the setting for how many tokens Claude spends on a response, a trade between thoroughness and token efficiency. Suppose the early turns are hard analysis and the later ones are short follow-ups. Per-message effort applies a new level to the later turns with a per-message `output_config`, and the prompt cache survives the change.

**Step 4: Investigate misses.** When a request fails to reuse the cache, use cache diagnostics. It compares the request with your previous one and reports the place where the prompt prefix changed.